Marisol runs a small tabletop-gaming community and spends most evenings in Discord. She keeps a Claude Code session open on her desktop and wishes she could message it from the chat app she already uses.

The Discord plugin in Anthropic's `claude-plugins-official` repository on GitHub does this. It is one of Anthropic's channel plugins, kept in `/external_plugins` alongside fakechat, iMessage and Telegram. The plugin links a Discord bot to Claude Code through an MCP server, a program that sits between the bot and Claude. Whenever the bot receives a message, the server forwards it to Claude. The same server gives Claude tools for the other direction: it can reply, add reactions and edit messages. Marisol writes to her bot in Discord, the message reaches her Claude Code session, and Claude's answer comes back through the bot.